Helm says the upgrade failed, but every server of your restored self-hosted Claude Managed Agents installation is ready. Suspect a step that comes after startup: a Kubernetes Job compares each environment's key with the database and fails on a key newer than the backup. Open another terminal, store the server's Deployment name in `$server`, and launch the server's `helm upgrade` again. During the wait, print the log below, using an environment name listed under `environments` in the server values file. It shows whether you must replace an environment key.

```bash
kubectl -n cma-server logs job/$server-environment-<environment-name>
```